A backend developer is writing the bootstrap endpoint for his company's Claude for M365 deployment on Microsoft Foundry. He wants Alice's traces labeled with her ID and team, and his first draft returns those labels as a nested JSON object.

That shape is wrong for the `otlp_resource_attributes` key, which adds attributes to the resource of every span and log record sent to the organization's OpenTelemetry collector. In a bootstrap response the value must be a JSON string, not an object or an array. The string holds comma-separated `key=value` pairs:

```json
{
  "otlp_endpoint": "https://otel-collector.example.com",
  "otlp_resource_attributes": "enduser.id=alice@example.com,team.name=platform"
}
```

To know which user is asking, the endpoint can rely on `entra_sso=1`, which makes the add-in send the user's Microsoft Entra token with each bootstrap request. Values are used as written, without percent-decoding. The add-in ignores the key when users sign in with a Claude account.